**`[Stopped after 10 tool-use turns]`**

`[Stopped after 10 tool-use turns]` is a message from the Ruby client in the Model Context Protocol (MCP) tutorial "Build an MCP client". It means that Claude kept asking for tools, so the client stopped at its `MAX_TOOL_TURNS` limit and returned the text collected so far. The client appends it when the last response still contains a tool request:

```ruby
if response.content.any?(Anthropic::Models::ToolUseBlock)
  final_text << "[Stopped after #{MAX_TOOL_TURNS} tool-use turns]"
end
```